Jetpost handles collaboration inside a single note: teammates reply, comment and edit in the same place. According to the plugin's listing in the Claude marketplace, Claude can read those replies and pick up where the thread left off. The listing's sample question "What did my team say about the launch note?" is one way a user might ask Claude about such replies.